Someone who can't open standalone Claude Design before it closes on December 14, 2026 may belong to an organization where it's off, or have a role that lacks it. An upgrade from a Team plan to an Enterprise plan can cause this. Moving and downloading projects are both blocked in the meantime. To restore access, an Owner enables the standalone version in Organization settings > Claude Design and, where custom roles are in use, gives the person's role Claude Design [standalone].